A trainer is preparing a workshop in a VM and wants attendees to see the responsibility warning that Claude Code shows before running without permission checks. She accepted it months ago, it no longer appears, and she is about to reinstall Claude Code to bring it back.

One settings edit is enough. Accepting the `bypassPermissions` warning dialog set `skipDangerousModePermissionPrompt` to `true` in `~/.claude/settings.json`, which is why later sessions skip it. To see the dialog again, she removes the key from that file or sets it to `false`:

```json
"skipDangerousModePermissionPrompt": false
```

She then starts an interactive session with `claude --permission-mode bypassPermissions`. If the dialog still doesn't appear, she should check the other settings files where the key can be set. Non-interactive mode shows no dialog at all.